A media company's captioning team is split between AWS and Google Cloud, and its developer needs to know where a hosted agent can run and whether one security checklist covers every option.

Claude Managed Agents is in beta, with the beta header `managed-agents-2026-04-01`. The beta is offered on four platforms: the Claude API, Amazon Bedrock, Claude Platform on AWS, and Claude Models on Google Cloud (Anthropic managed).

The checklist does not carry over unchanged. On Amazon Bedrock, some Managed Agents security settings are not available or have other defaults, so she should check those differences first; AWS publishes "Security and IAM roles for Claude Managed Agents" for what she secures there. On Google Cloud, she should understand access through Google Cloud IAM before relying on workspaces to limit access.